**`httpx2`, `base64`, and `anthropic` in a Python image request**

`httpx2` fetches the image, `base64` encodes it, and `anthropic` sends it to the Claude Messages API. One line chains the first two steps and decodes the result as UTF-8 into `image_data`, which becomes the `data` of the image block's `base64` source.

```python
import anthropic
import base64
import httpx2

image_url = "https://platform.claude.com/docs/images/vision-example.jpg"
image_data = base64.standard_b64encode(httpx2.get(image_url).content).decode("utf-8")

message = anthropic.Anthropic().messages.create(
    model="claude-opus-5-6",
    max_tokens=1024,
    messages=[
        {
            "role": "user",
            "content": [
                {
                    "type": "image",
                    "source": {
                        "type": "base64",
                        "media_type": "image/jpeg",
                        "data": image_data,
                    },
                },
                {"type": "text", "text": "What is in the above image?"},
            ],
        }
    ],
)
```